**With or without example values**

Some users arrive with sample values for their prompt template's placeholders, and others have only the template. Claude can be asked for synthetic test data in both cases, using a different prompt for each. That is why Anthropic's synthetic test data notebook (Claude Cookbook, published August 16, 2024) carries a pair of data-generation templates, stored in Python as `synth_test_data_prompt_template_with_example` and `synth_test_data_prompt_template_without_example`.